**Capacity memo: which usage tier can hold a 450,000-item relabeling job in the Message Batches API?**

We need Claude to relabel 450,000 product records, one record per batch request. A batch request is a single part of a Message Batch, and each one counts against the queue limit no matter how many batches we use.

The Message Batches API has its own rate limits, shared across all models, so splitting the job between two models adds no room. There is a requests per minute (RPM) limit to all API endpoints and a limit on batch requests in the processing queue at one time. Ramp limits, which restrict how fast token usage on a model can grow, do not apply to this API.

| Tier | RPM | Queue maximum | Per-batch maximum | Fits 450,000 at once? |
| --- | --- | --- | --- | --- |
| Start | 1,000 | 200,000 | 100,000 | No |
| Build | 2,000 | 300,000 | 100,000 | No |
| Scale | 4,000 | 500,000 | 100,000 | Yes |

Every tier in the table needs at least five batches, because a batch holds 100,000 requests at most. On Scale, all five fit in an empty queue and leave 50,000 places. On Build, three full batches fill the queue; on Start, two do. The remainder must wait, since a batch request occupies the queue until the model has successfully processed it.

If a future job needs limits above Scale, that is the Custom tier. We would contact sales through the Rate limits page in the Claude Console (`platform.claude.com/spending/rate-limits`). Organizations on Claude Models on Google Cloud (Anthropic managed) or Claude Platform on AWS use **Request higher limits** on that page, if it appears.